**Allowing Opus 4.8 and Sonnet 4.5 on `us.` profiles in Claude Code**

Suppose an administrator wants Claude Code's launch-time access checks on the Amazon Bedrock Invoke API to consider only Opus 4.8 and Sonnet 4.5, and the deployment's models resolve to `us.` inference profiles. Each model has to be written as the profile ID the checks would send, region prefix included, because that ID is what gets compared. The managed settings that do this, on v2.1.287 and up, pair `availableModels` with `enforceAvailableModels`:

```json
{
  "availableModels": [
    "us.anthropic.claude-opus-4-8",
    "us.anthropic.claude-sonnet-4-5-20250929-v1:0"
  ],
  "enforceAvailableModels": true
}
```